**Q: Got "You've hit your Opus limit" in Claude Code mid-task. Am I done until it resets?**

You can keep going. That message is specific to one model family, so run `/model` and choose a model outside the Opus family:

```text
/model
```

The same applies in the other direction: after "You've hit your Sonnet limit", moving to a model that isn't in the Sonnet family gets you working again.

Read the wording closely, though. "You've hit your session limit" and "You've hit your weekly limit" describe a subscription plan's usage window shared by all models, and a model switch does nothing for those two.